**ERP Pre-Sync, ERP Post-Sync and Rollup Breakdown compared**

In the TRES Finance plugin for Claude Code, the analysis playbook of the `tres-report-analyzer` skill tells Claude what to check in each TRES report export. Three checklists each contain an arithmetic test that totals agree, but they test different things.

| | ERP Pre-Sync | ERP Post-Sync | Rollup Breakdown |
|---|---|---|---|
| Identifier | `PRE_SYNC_JOURNAL` | `POST_SYNC_JOURNAL` | `ROLLUP_BREAKDOWN` |
| Arithmetic test | Debits equal credits on the Chart of Accounts Summary tab | Total debits equal total credits across all synced entries | Individual transaction amounts sum to the rollup total |
| Counts | Configuration Status: Ready, Missing Account, Missing Fiat Value, other | Sync Status: Synced, Failed, Pending | Original transactions versus rollup parents |
| Date range | Not on the checklist | Synced entries | Underlying transactions |

The Pre-Sync checklist is the only one of the three that spans two tabs. From the Chart of Accounts Summary tab, Claude lists every account with its debit and credit totals. From the raw_data tab, it lists each transaction with "Missing Account" status, counts the transactions that have no fiat value, and flags duplicate journal entries, defined as one TX Hash appearing multiple times with the same account.

For Post-Sync, the detailed listing concerns failures: every failed sync is to be shown together with its error message.

A rollup parent stands for a group of individual transactions. Besides testing the sums, Claude is asked to name the largest rollup group, which is the rollup with the most individual transactions behind it.